**Keeping one session away from another session's files**

With Claude Managed Agents (beta), a cloud environment gives every session its own fresh Linux container on Anthropic-managed infrastructure. Once tools run on hosts you operate, separating sessions is something you must arrange. The same goes for limiting outbound network traffic (egress) and hardening the image the sandbox is built from. These duties belong to whoever operates the worker hosts, the machines that execute tool calls, and that operator is you when you choose a self-hosted sandbox.